Anthropic's directory, the catalog of plugins and connectors that people browse inside Claude, checks every submission before listing it. A plugin bundle, which is a plugin folder with skills, commands, agents, hooks, and MCP server references, is also checked again whenever a new version arrives. Each version of a bundle goes through two checks: automated validation and a security scan. The plugin pre-submission checklist lists what the validation step examines.